# Troubleshooting: the SSH host allowlist in Claude Desktop

`sshHostAllowlist` is a managed setting, deployed by an organization, that lists hostname patterns a Claude Desktop SSH session may connect to.

**SSH sessions are off for every host.** Three causes are worth checking. An empty array turns SSH sessions off. On Claude Desktop v2.26454.0 or later, a value that Desktop can't read as a list of hosts counts as an empty array until it is corrected, and `true` or an object falls in this group:

```json
{
  "sshHostAllowlist": true
}
```

`null` is the exception and counts as unset. Finally, although an unset key normally allows any host, SSH sessions are off by default with a third-party provider.

**The target host is listed, yet the connection is blocked.** From Claude Desktop v3.1623.0 onward, the session's jump hosts must match a pattern too. Add each one to the list.

**The list seems to have no effect.** Only the Desktop app reads this key, and only from managed settings; the Claude Code CLI doesn't read it. Desktop also doesn't read it from a policy helper, so it belongs in the policy or file that names the helper. If you deliver server-managed settings, set the same list there and on each computer. Without server-managed settings, Desktop takes the key from one managed source by default.

**An empty array was deployed, but SSH still works.** Check whether the highest-ranked source sets `managedSourcesBehavior` to `"merge"`. Desktop then combines the lists from every admin source and can allow a host that only one list matches, so sessions can stay on for hosts that another source lists.